An airline's crew-scheduling team records the JSON that its C# and PHP services exchange with Claude and replays it in tests. Upgrading breaks references to several tiny enums that each had a single member, and the team wonders whether the recordings are affected by their removal.

They aren't. In the C#, Go, Java, PHP, and Ruby SDKs for Claude API version `2026-10-21`, a required field that can hold only one value is a constant. Earlier versions gave such a field an enum type of its own with one member, like `BetaManagedAgentsTextBlockType` in C# and Go, and those types are gone. The JSON that the SDK sends and reads for these fields is the same, so the work is confined to code that names the removed enums. One flag in the `ant` CLI is affected too.